The `content` field of a `compaction` block (the summary block of the Claude API beta Messages API) follows different rules depending on `signature`. A block that carries a `signature`, under the compact-2026-09-04 beta, never has null `content`. A block without one has null `content` when no summary was produced. Such a null-content block can be sent back as returned, and the server ignores it.

```json
{
  "type": "compaction",
  "content": null,
  "encrypted_content": null
}
```